**Two ledgers for one eval row**

To compare what variants of a Claude application cost, an eval keeps two amounts apart. The first belongs to the variant: the tokens recorded for the row, charged at the rates (cache rates among them) of whichever model the row really ran on, never at a single assumed price. The second belongs to grading. Mixed into the first, the LLM judge's cost would mask or shrink the gap between variants, so it gets fields of its own, `judge_model` and `judge_usage`.